**Looking up providers, destinations and senders in Common Room**

Personal flows and sequences in Gong, HubSpot, Outreach and Zoom Engage show up when the sender is included in the destination lookup. That lookup has three modes: `kind: sender` for the people who can send, `kind: destination` for a provider's call lists, campaigns or sequences, and `kind: provider` for the connected providers, whose ID serves as the destination in a CRM export. The Common Room plugin's contact-actions skill does all of this, per action, with commonroom_list_action_destinations.